Recovering from a lost connection, coming back after a restart, carrying on past a failing tool or a send that didn't go through, and skipping a tool whose call was interrupted during approval: a simple TypeScript stream loop for custom tools in Claude Managed Agents does none of these. It halts on the error or the failed send, and it still executes the tool for the closed call. The pattern that covers them all is the reference custom tool loop, which tracks each call's state from the session's own events. It needs version 1.19.0 or newer of `@anthropic-ai/sdk`.